When a hiring manager needs both an offer letter that states compensation and terms and some guidance for the negotiation, Claude Cowork has a prebuilt starting point. It is structured for those two drafts from the outset. The skill is `/draft-offer`, one of the recruiting skills that ship with the Human Resources plugin.